To get a list of brand violations sorted into categories, with a confidence rating attached to every item, give Claude access to two things: the folder that holds your image exports and the brand guidelines they should follow. Claude Opus 5.5 does the high-resolution reading. This workflow is the Claude Cowork example task for auditing a folder of visual assets against your guidelines.